After recording six long interviews with farmers for an agriculture podcast, a producer cannot remember which guest talked about irrigation costs and which talked about seed prices. Replaying every session would take days, and he would rather ask an assistant about the contents.

The Riverside connector for Claude addresses this. Riverside is a platform for creating videos and podcasts, and once it is connected, Claude can read the user's transcripts, the written text of what was said, and understand what is in the recordings. The condition matters: the connection has to be made first, through "Add to Claude" on the Riverside listing in the Claude marketplace. With that done, the producer can ask Claude what each farmer discussed, and Claude can answer because it has read the transcripts of those recordings.